One capital letter accounts for a common failure when embedding a Zoom meeting in a web page. Among the failure points in the "Custom Meeting UI (Web)" guide of the partner-built Zoom plugin for Claude is the "Wrong password field name in the wrong view". Code that passes `passWord` to `client.join` has made this mistake if it uses Meeting SDK Component View, where the correct call is `client.join({ signature, sdkKey, meetingNumber, userName, password })` and the field is `password`.